Comparing two net return figures for the same household, a practice manager sees they may rest on different fees and asks whether the platform's setting can simply be changed to match. The portfolio-rebalance-review skill in Anthropic's Claude for Financial Advisors plugin explains the gap and declines the change. The analytics platform's analyses carry an advisor-level fee preference, and that advisory fee affects the platform's net figures. The skill tells Claude to state the preference in the Data Note beside the figures, and to note where it differs from the net-of-fees basis that Step 1's performance already uses. Claude is never to write that preference, because changing it is a billing action, not an analysis artifact, and falls outside the skill's scope.